**Before and after Claude Fable 5: unattended agent runs at Rakuten**

Yusuke Kaji, Rakuten's General Manager of AI for Business, contrasted Claude Fable 5 with earlier models in an Anthropic article dated July 20, 2026. The comparison reflects his experience.

| | Earlier models | Claude Fable 5 |
|---|---|---|
| Checking its own work | Did not check as they went | Checked far more often than any prior model |
| Early wrong turn | Went unnoticed and compounded | Caught and corrected mid-run |
| How work was handed over | Well-defined chunks | A whole task, several at once |
| Unit of delegation | The task | The decision |

Before Fable 5, leaving an agent alone on a multi-hour task was a gamble. On a job planned for five hours or a full day, a single mistaken assumption at the start could burn the whole run, and only a person checking in could catch it. The failure lay in missing self-verification, meaning a model's checking of its own work during a run.

Kaji said Fable 5 changed the calculus for days-long agentic runs. He praised its self-reflection and self-verification: "Compared with previous models, it understands its mistake before I point it out at 2 a.m. or 3 a.m.—so that I can sleep." Because the model corrected itself along the way, sign-off became feasible for the first time.

Memory between runs added to the effect. "Our agents with memory remember what went wrong in past sessions and avoid repeating those mistakes," Kaji said. Total tasks kept climbing while those that truly needed a human stayed at a focusable level, and he ranked not having to steer mid-run as the biggest productivity win.